# Configuration review: a rollout plan for resumed SSH sessions

The plan concerns `/resume` in Claude Desktop 6.28899.6 or later on Amazon Bedrock, which continues a Claude Code session saved on a Linux or macOS SSH host and copies it to the device.

> "`allowedWorkspaceFolders` is set, so only files from listed folders can appear on devices."

Incorrect. The list restricts which folder a user picks. The earlier session may have run in a terminal, where the list has no force, and its conversation can contain file contents from anywhere else on the host.

> "`codeSessionRetentionDays` will clear the copies."

Alone, that key leaves the resumed session and its copy in place. Set `codeSessionRetentionIncludeSshAndWsl` to `true` as well. A user can also delete the session in Claude Desktop, which stops the copying and removes the device's copy. The host's file remains, with the turns that Claude Desktop added.

> "We'll replace the hosts' managed settings next month, and Claude Desktop will flag any problem."

It won't. The provider check runs up to the first message, and again only if the host's address is edited. The new settings need an `allowedProviders` list with only `bedrock` and `mantle`, or no such list and this entry:

```
"parentSettingsBehavior": "merge"
```

A launcher that starts Claude Code on the host must also go on forwarding every option and variable. Otherwise, resumed conversations stop being held to Amazon Bedrock, without any message.

> "The Bedrock check keeps each session in its original account and region."

The check sees no difference between AWS accounts or regions, and deserves only as much trust as the session file that it reads. A session begun in an account with its own retention rules can carry on in another account.